**Q: We save production conversations with Claude Haiku 5.5 and want to rerun them from a separate, unrelated account for testing. Will the saved thinking blocks work there?**

They won't. A thinking block generated by Claude Haiku 5.5 is usable only in the account that produced it, or in an account linked to that one. An unrelated account is neither. Replay each stored conversation through the account where it originated; if your archive mixes conversations from several accounts, track the origin of each so you can route it correctly. This differs from Claude Haiku 4.5, and it concerns only teams that store conversations and replay them across accounts. Single-account setups are unaffected.